Prompts and document content go to Anthropic when a member logs in to the Claude for Microsoft 365 add-in with, for example, a personal plan. Members are able to do this because they can switch the add-in's connection or use a different paid account, and admin-set add-in settings reach only members signed in to the admin's organization. Admins set them in the Enterprise Admin Console, under a beta Anthropic announced on November 20, 2026.